**My Zoom App is just a blank panel, no error at all. The Marketplace allowlist only needs my own domain, right?**

No, your own domain is not enough. The zoom-apps-sdk skill in the Zoom plugin (anthropics/knowledge-work-plugins) says the domain allowlist in the Zoom Marketplace must include your app's domain, `appssdk.zoom.us`, and any CDN domains. A blank panel with no error is what a Zoom App shows when its domain is not on that list. If you develop locally through ngrok, check whether the address changed: free ngrok URLs change on restart, and Marketplace must be updated each time. The skill names four places to update: Home URL, Redirect URL, OAuth Allow List and Domain Allow List.